**`output_config` on a turn-scoped system message**

`output_config` is not allowed on a turn-scoped system message in the Claude Messages API. A turn-scoped message is a `role: "system"` entry with `clear_at: "next_user_message"`, which renders only until a later user message exists (beta, header `mid-conversation-system-clear-at-2026-08-21`). Combining the two returns a 400 error:

```text
messages.3: output_config is not permitted on a turn-scoped system message (clear_at: 'next_user_message')
```

To send `output_config`, use a different `role: "system"` message and leave `clear_at` off it.